Priority Tier is the Claude API service tier whose requests the API prioritizes over all other requests. That prioritization helps minimize "server overloaded" errors, including during peak times. Only organizations with an existing capacity commitment can use it, through their contract end date, since service tiers are legacy and commitments are no longer sold.